An engineering director already has the basic NVIDIA OpenShell setup for Claude Managed Agents running. Before approving per-agent network limits, she asks how much would be replaced and how much new code her team would maintain.

The `openshell-policy` quickstart in anthropics/claude-quickstarts replaces none of the existing machinery. It plugs into `../openshell/on-work.sh` through that script's policy hook, `ON_WORK_HOOK`, which the `openshell` README describes. The poller, the sandbox lifecycle and the token handling therefore remain the `openshell` quickstart's own. By the README's count, a team adopting it would own about 3,900 lines of Python in `src/agentpolicy/`, an 80-line hook, and the policy files. For her review, `ARCHITECTURE.md` explains the design and the trust boundaries, and `ISSUES.md` lists the OpenShell issues found while building it.